A graduate student in combinatorics left a long automated attack on an open problem running overnight. In the morning she wants to know what the final write-up is supposed to contain before she reads it.

She ran `/math-proof:siege`, a skill in the math-proof Claude Code plugin. It works in rounds, in which a judge sub-agent writes questions and independent workers answer them. Once the rounds have concluded, the skill's DRAFT BRIEF tells the judge to write `DIR/proof.md`, where DIR is the run directory. The file must hold three things. The first is the strongest route to the goal, meaning the most complete argument the attempt found, with its full argument spelled out. The second is a short note on every other route worth recording. The third is an honest statement of anything that remains a gap.